A company selling a contract-drafting assistant wants to offer eligible business customers a version where prompts and replies aren't stored. Its AWS account has zero data retention (ZDR) on Amazon Bedrock, and an engineer is about to set the retention mode to `none`, which makes Bedrock block any model that would store requests or responses.

Each Claude model needs a check first. On the `bedrock-mantle` endpoint, she sends the request under "Check a model's effective mode and allowed modes" in AWS's data retention guide. When `allowed_modes` includes `none`, the account can use that model with ZDR. When `none` is missing, she keeps the current mode and contacts her Anthropic account team.

The check is repeated in each AWS region in use. An account or project serving Claude Fable is handled differently: its mode stays unchanged, because `none` can block Claude Fable, and the account team is contacted.